WithWings is a platform that uses the Claude Compliance API to discover the AI agents and sessions across a Claude Enterprise environment. After discovery, it maps the identities, permissions, and integrations that belong to them. The Compliance API is the interface that lets security and compliance tools monitor Claude activity. Setting up WithWings on Claude Enterprise requires the Primary Owner to enable that API, followed by the creation of an access key.